**Reference card: Python SDK member methods for Claude Enterprise**

Five Python SDK methods cover members of a Claude Enterprise organization in the Admin API. Each one needs an Enterprise Admin API key, read from `ANTHROPIC_API_KEY`, that carries the matching scope.

```python
client = anthropic.Anthropic()
uid = "user_01AbCdEfGhIjKlMnOpQrSt"

client.organization.users.list(email="jane@example.com")
client.organization.users.retrieve(uid)
client.organization.users.update(uid, role="managed")
client.organization.users.remove(uid)
client.beta.organization.users.sign_out(uid)
```

**`list`** calls `GET /v1/organizations/users` under `read:members` and orders results with the newest additions first. Its `email` argument locates a particular person. Capitalization doesn't matter, and common variants count as matches, so `jane+hiring@example.com` matches `jane@example.com`.

**`retrieve`** calls `GET /v1/organizations/users/{user_id}` for one member by ID, also under `read:members`.

**`update`** sets the role. The value `user` requires `write:members` alone. The value `managed`, a role whose permissions come from the custom roles attached to the member's groups, requires `write:rbac_groups` as well.

**`remove`** sends `DELETE /v1/organizations/users/{user_id}` under `write:members`. Any purchased seat that the person occupied goes back to the organization's pool, and the result has type `user_deleted` and the member's `id`. It can't remove anyone whose role is `owner`, `membership_admin` or `primary_owner`.

**`sign_out`** ends a member's sign-ins on every browser and device without removing them. It is the only one of the five reached through `client.beta.organization.users`, because the endpoint is in beta; the other four live under `client.organization.users`. Requests to it must carry `anthropic-beta: admin-user-sign-out-2026-10-08`, and the SDK attaches that header itself.